A consulting firm has been running Claude Desktop under the Enterprise Admin Console's configuration. Leadership now wants staff on the regular app in a different organization, and the IT manager needs every laptop to land in the right place.

The route to standard Claude Desktop is a managed profile (a macOS configuration profile, Windows registry policy, or Linux managed settings file) made of standard Claude Desktop keys. In it, she sets `forceLoginOrgUUID` to the ID of the organization that the users are moving to. The key has to remain after the move. On Claude Desktop 2.37337.0 or later, a device whose profile lacks it goes back to the admin console's configuration at its next launch, and the user isn't asked. Conversations created under the console's configuration remain on the device but aren't listed in the history under the profile.